When a request asks for a Salesforce record to be changed, checking limits is the purpose for which one read-only skill is meant to be loaded. That direction comes from the skill's own description, which otherwise centers on guiding pipeline reviews. The skill is salesforce-ask, part of the Claude marketplace plugin Sales Analytics Agent.